**Q: No branch protection anywhere in our repo. Does `REVIEW.md` still do anything for Code Review?**

It's still read, but only the root file. When the default branch isn't protected and the pull request's base branch has neither a classic protection rule nor a ruleset, Claude Code's Code Review reads the root `REVIEW.md` from the default branch and nothing more.

Subdirectory `REVIEW.md` files aren't read, and includes aren't applied. An include line such as `@review-api.md` stays as plain text, or is left out if the pull request changes the file it names. Skill files aren't included either.

Protect the default branch to get included files and most subdirectory files. A review that reads the protected default branch's copy also honors root-file instructions that lower severity, exclude paths, or cap nits.